**Explaining an AI policy to staff, board and donors**

Three audiences need to hear about a nonprofit's new AI policy. Employees can receive slides and handouts whose decision trees show when a matter goes to a human. The board can see a PowerPoint deck presenting the policy. Donors can get wording suited to annual reports, FAQ pages on the website and direct inquiries. All three come from follow-up prompts sent to Claude in the conversation where the policy was drafted.